**`prompt.md` frontmatter fields in Claude Code plugin evals**

`prompt.md` holds the prompt and settings for one test case run by `claude plugin eval` (Claude Code v2.1.269 or later). Its frontmatter accepts only these keys: `schema_version`, `name`, `description`, `tags`, `plugins`, `runs`, `expected_outcome`, `model`, `max_turns`, `timeout_seconds`, `allowed_tools`, `disallowed_tools`, `append_system_prompt`, and `env`. An unknown key is an error. Two fields, `description` and `expected_outcome`, are written for humans and aren't used at run time. `schema_version` is the case format version, `"1.1"`, and cases written as `prompt.md` get it automatically, so you rarely set it.